**Which line of TypeScript tells Claude Code that my MCP server is a channel and not an ordinary server?**

It is the `claude/channel` key inside the server's experimental capabilities. A channel is an MCP server that pushes events into a Claude Code session, and Claude Code registers a listener when it sees that key. With the `@modelcontextprotocol/sdk` package, the setup looks like this:

```ts
import { Server } from '@modelcontextprotocol/sdk/server/index.js'
import { StdioServerTransport } from '@modelcontextprotocol/sdk/server/stdio.js'

const mcp = new Server(
  { name: 'webhook', version: '0.0.1' },
  {
    capabilities: { experimental: { 'claude/channel': {} } },
    instructions: '...',
  },
)

await mcp.connect(new StdioServerTransport())
```

The final call connects the server to Claude Code over stdio. Channels are in research preview, and Team and Enterprise organizations must explicitly enable them.